**Claude already had a QuickBooks connector. Isn't the "Intuit QuickBooks" plugin just the same thing with a new name?**

They aren't the same. The Intuit QuickBooks plugin for Claude differs from the older QuickBooks connector in three ways:

- It uses a new Intuit QuickBooks connector.
- It adds skills for common bookkeeping tasks.
- It lets Claude read and update your general ledger, which is the main record of your business's transactions.

The plugin is available in the United States for all Claude plans on web and desktop, with some features depending on your QuickBooks plan. If you use the older connector today, add the plugin and sign in with your Intuit account.